An approval callable that questions only script execution and uploads has a blind spot in Claude's browser toolset (beta, Python and TypeScript SDKs). One kind of navigation runs script in the open page, yet reaches `confirm` labeled as `navigate` and gets approved, whether or not `javascript_exec` is enabled. Closing the gap is the driver's job: it has to reject these URLs. Anthropic's example does so in the URL policy, ahead of `confirm`. The URLs to refuse are those with the `javascript:` scheme.